For AWS customers who want the whole Claude Platform but prefer to reach it through AWS, Anthropic released a generally available route. Its changelog stated that "AWS customers can now use the full Claude Platform through AWS." The product that Anthropic announced for this purpose is called Claude Platform on AWS.